**Thirteen reasons behind a security control's rating**

Thirteen documented reasons can explain a control's result in the Claude Compliance API security posture response (`GET /v1/compliance/organizations/{organization_id}/security_posture`). Four describe manual controls, which only a person can check: `attested_completed`, `attested_accepted_risk`, `not_attested` and `attestation_not_enabled`. Five compare the current value with the recommended one: `passed`, `matches_profile`, `exceeds_baseline`, `review` and `failed`. The other four are `failed_check_accepted_risk`, `descriptive`, `not_applicable` and `not_evaluated`. All of them appear in the `status` field, which may gain further values; fall back to `rating` for any unfamiliar one.